Turn classification is the step that per-message effort on the Claude API leaves to the application. Per-message effort raises the model's effort level only for hard turns, so something has to decide which turns those are. Where the application already knows the task type, that can be the deciding signal. The alternative is a classifier, and it is not free: the time it takes and the turns it labels wrongly both count toward the result.